An automation script that Rosa wrote to check on her sandboxes freezes at one line and never returns, even though she set a time limit. The same command runs fine when she types it herself.

The line calls `openshell sandbox exec`, NVIDIA OpenShell's command for running something inside a sandbox. When stdin is not a terminal, `sandbox exec` reads it to the end before it sends the request. In a script, an inherited pipe that stays open blocks the command forever, and `--timeout` never fires.

The fix is to redirect stdin:

```
openshell sandbox exec ... </dev/null
```

`on-work.sh` in the `openshell/` demo of anthropics/claude-quickstarts does the same on its `pgrep` call. Rosa needs the redirect only on `sandbox exec`, because the other `openshell` subcommands do not read stdin.